**After I archived a memory store, it vanished from my Bedrock list results. How do I get it to show up again?**

Add `include_archived=true` to the request. The Claude API's beta List Memory Stores (Amazon Bedrock) endpoint omits archived stores by default, because its optional boolean query parameter `include_archived` defaults to false.

```
GET /anthropic/v1/memory_stores?include_archived=true
```

With the parameter set to true, archived stores are included in the results. You can tell them apart by the `archived_at` field on each item, which holds the time the store was archived and is null for a store that hasn't been. Resend `include_archived=true` with each paginated request, since the cursor carries no filters.